Timeouts that fire while Claude is thinking, because a client or proxy is waiting for text, have two fixes on the Claude API. One is to raise the timeout of the component that gives up. The other is to reset that component's timer on each event it receives, whether or not the event contains text. The second approach is possible because the API keeps the stream open during thinking by sending events without any text in them, for example empty `thinking_delta` events.